`depth` and `pending` count different stages of the queue in self-hosted Claude Managed Agents (beta), and both come from `GET /v1/environments/{environment_id}/work/stats`. The first is the number of items waiting for a worker to claim them, useful for scaling the worker fleet or alerting on backlog. The second is the number of items already claimed but not yet acknowledged. Because the worker helpers acknowledge each item before processing it, `pending` stays near zero in normal operation. A value that remains above zero points to a worker that stalled between claiming and acknowledging.